**Making Anthropic reject default-audience Kubernetes tokens**

Getting Anthropic to refuse the default-audience tokens that all Kubernetes pods hold takes one value set in two places. Under Workload Identity Federation for the Claude API, the pod spec projects a dedicated token:

```yaml
volumes:
  - name: anthropic-token
    projected:
      sources:
        - serviceAccountToken:
            audience: https://api.anthropic.com
            expirationSeconds: 600
            path: token
```

That token carries `aud: ["https://api.anthropic.com"]`. The federation rule, which selects the tokens eligible for exchange, demands the same string in its `match` block: `"audience": "https://api.anthropic.com"`. Every Kubernetes federation rule should include this `audience` matcher.